**Q: A colleague left a comment on our shared tracker in Claude asking for a different look. Do I have to make that change by hand, and will it mess up the task statuses?**

You can hand it to Claude. When someone leaves a comment on a shared artifact (a doc, tracker, or similar item that Claude built from a chat), you can ask Claude to make the update right from the comments.

Claude handles both kinds of request. It can change the content when the comment calls for that, and it can change things like the style while leaving the actual content and statuses untouched. Your colleague's request is the second kind. What you can make and share depends on your Claude plan.